**Keeping a hand-tuned control flow, or giving it up**

The engine behind a text-adventure game decides after every model reply what happens next: roll dice, update the inventory, or ask again with a different prompt. Its author is proud of that logic and wonders which way of building with Claude preserves it.

The deciding question is who builds the agent loop, meaning the cycle of prompting the model, running tools and continuing. The Messages API gives direct prompting access, so the developer writes a custom loop and keeps fine-grained control. That matches the game engine.

Claude Managed Agents, in beta, is the other route. It supplies a pre-built, configurable harness that runs in managed infrastructure, and it is best for long-running and asynchronous work. If the author later wants a background job that playtests every branch for an hour, with no loop of his own to write, Managed Agents fits that job.